Olga marked her bakery chatbot's instructions for reuse, sent several test questions to Claude Opus 5.5 through the Claude API, and got normal answers. Nothing seemed to be stored, though. Her instructions are a few short paragraphs, roughly 300 tokens.

Prompt caching is meant for long text, so each model has a minimum length for the prefix, which is the text from the start of the request through the block marked with `cache_control`. The minimum is 512 tokens on Claude Opus 5.5 and as many as 4,096 tokens on some older models. When the prefix is shorter than the minimum, the request is answered as usual, without caching.

Olga can confirm this in the response's `usage` field. When the prefix is too short, `cache_creation_input_tokens` (tokens written to the cache) and `cache_read_input_tokens` (tokens read from it) are both 0.